Customers at a sandwich chain's ordering kiosk tap the screen twice because the reply takes so long. The orders themselves are correct: the developer just finished a `/claude-api hillclimb` run on this Claude API app, with order accuracy as the goal. Reading more failed eval cases won't explain the wait.

`/claude-api latency-optimize` is the workflow that fits. It starts from where the time goes rather than from the eval's failures, and it uses the existing eval to check that quality holds while the kiosk gets faster. The accuracy eval that drove the hill-climb therefore keeps working as the safety check.

The command is the named next step after a hill-climb whose goal was neither cost nor latency, provided latency still matters to the app's owner. For the kiosk both conditions are met, so the final report points to it.